# Pairing session: reading `generated.tf` after an Anthropic Terraform provider import

Ravi had added `import` blocks for existing Claude Platform resources and run `terraform plan -generate-config-out=generated.tf`, which writes resource blocks for imported objects. He asked Mei to look at the output.

**Ravi:** The URLs in my agent's `mcp_servers` came out as `null`. Did the import break?

**Mei:** No. URLs are sensitive, so generation leaves them `null`. Vault credentials get the same treatment for `mcp_server_url` and `token_endpoint`. You type them into `generated.tf` yourself.

**Ravi:** Anything else absent?

**Mei:** Secrets and skill files, because neither can be imported. Secrets belong in the write-only arguments, whose names end in `_wo`, on vault credentials and on a deployment's GitHub repository. Skill files belong in each skill's `file` blocks.

**Ravi:** My `anthropic_beta_telemetry_destination` has no `headers_wo` either. Will it lose the API key for our observability platform?

**Mei:** It keeps the request headers it already sends. The argument is absent because the API never returns those values. If you want Terraform to manage them, set `headers_wo` and a new `headers_wo_version` in the same apply. Then run `terraform plan` to check, and `terraform apply` to finish importing.

**Ravi:** Afterward I want these deployments on a new agent. Can I swap agents in one go?

**Mei:** Use two applies, because destroying an agent permanently archives its deployments and the plan won't show that. First add the new agent's block, repoint each deployment's `agent` argument, update `version` if the argument sets it, turn off the old agent's deletion protection, and apply. When that succeeds, delete the old agent's block and apply again.